A product marketer uses Claude in two places in Slack: the shared launch channel and a private one-to-one chat. She has connected her Claude account, and she wonders whether both conversations run under the same identity.

They don't. With Claude Tag, work in channels runs under Claude's own service accounts, which belong to the agent, and connected tools attribute its actions to those accounts. A one-to-one DM from a member who has connected a Claude account runs on that member's own claude.ai account instead.

Her launch channel requests therefore run as Claude, and her private chat runs on her claude.ai account. If she wants an action attributed to Claude's service accounts, she should ask for it in the channel. This rule covers members with a connected Claude account; DMs from members without one are a separate case.